Two alarming messages reached the developer of a farmers-market stall finder on the same morning. Submitting the AWS sign-up form for Claude produced a failure banner. Later, a command from his setup notes printed a line beginning with `[ERROR]`.

Both concern outbound web identity federation, the AWS account setting that Claude Platform on AWS needs, and both are easy to handle. The banner "Sign-up failed: Failed to enable OutboundWebIdentityFederation" can appear on first submit because the IAM enablement can take a moment to take effect. The remedy is to click **Continue** again. The second message comes from this command:

```bash
aws iam enable-outbound-web-identity-federation
```

A response of `[ERROR] (FeatureEnabled) ... already enabled` means the setting is already on for the account, so he can move on. Running `aws iam get-outbound-web-identity-federation-info` verifies it.